**Reference: tools of the Bajaj Finance connector for Claude**

Listed in the Claude marketplace, the Bajaj Finance connector joins Claude to a user's Bajaj Finance account. The user can then check loans, dues and the EMI Network Card by asking in plain language, with no need to log into the Bajaj Finance app or website. EMI is short for equated monthly instalment.

The connector provides 11 tools, which are the named functions that it makes available to Claude. The table sorts them by the wording of their names.

| Name pattern | Count | Tools |
|---|---|---|
| Begins with `customer_` | 2 | `customer_details`, `customer_relations` |
| Begins with `loan_` | 3 | `loan_dues`, `loan_flexi`, `loan_summary` |
| Contains `emi_card` | 2 | `emi_card_details`, `show_emi_card` |
| Begins with `product_` | 4 | `product_constraints`, `product_faq`, `product_info`, `product_master_list` |

The largest group by name is the four `product_` tools, followed by the three `loan_` tools.

On loans, the marketplace listing describes two capabilities. First, users can view their active loans, together with the status, EMI amounts and outstanding dues. Second, they can check Flexi loan details, and available withdrawal limits are among those details.